**Questions an owner might ask about plan-payroll**

plan-payroll is a skill in Anthropic's Small Business plugin that forecasts cash, helps collect overdue invoices and prepares a payroll run in one chain.

**Why not check cash one day and run payroll another?**
The skill's position is that owners do not have two separate questions. It handles "can I make payroll" and "run payroll" as a single worry, on the reasoning that dividing them between two sessions leads to a run being keyed in at 11pm when nobody has looked at the bank balance.

**If overdue invoices add up to more than the shortfall, is payroll safe?**
That depends on timing. The skill directs Claude to link the overdue-invoice ranking back to the cash forecast, showing what will be collected inside the horizon (the forecast window) and whether that amount actually closes the payroll gap. Its own example is a reminder that pays in 45 days, which does nothing for a Friday run. Claude is told to say so in such a case.

**What does a QuickBooks Payroll user receive?**
The result is a validated run sheet, a person-by-person listing of the run, which the owner keys in. The QuickBooks Payroll connector offers reads but has no write for staging a run.

**What if no payroll system is connected?**
An owner with neither Gusto nor QuickBooks Payroll also gets a validated run sheet for manual entry. The skill calls that "a complete outcome, not a degraded one."

**What happens when Gusto reports blockers?**
The chain ends on the run sheet here as well, and the sheet inherits the blocker list from payroll-prep, the skill that prepares the run.